A marketing team auditing content can be given read-only access, while developers building agentic workflows can have write tools unlocked. These two cases are the examples that the Claude marketplace listing for Contentful MCP uses to show how space admins decide exactly which Contentful tools AI clients can use. Every space is configured separately, through a dashboard that admins get after installing the Contentful Remote MCP App.